Happy paths, edge cases and boundary conditions, error handling verification, mock data for external dependencies and clear descriptions are what generated tests are meant to contain in the `code-quality` sample Claude Code plugin. To get there, the agent analyzes the code, maps every execution path, designs inputs that cover all of them, defines expected outputs as assertions, and writes the tests in the project's framework. The plugin-structure skill of plugin-dev (anthropics/claude-plugins-official) defines this five-step agent in `agents/test-generator.md`, the `test-generator` agent.